Say an application needs a weather tool called with arguments that fit its schema, and it runs on Claude Opus 5.5. Forcing the call with `tool_choice: {type: "tool", name: ...}` or `{type: "any"}` gets a 400 from the Claude API on that model, as it does on Claude Opus 5.6, Claude Sonnet 5.5 and 5.6, and Claude Fable and Claude Mythos 5.1 and 5.2. Two routes remain. One is structured outputs. The other is a prompt instruction to call the tool, paired with `tool_choice: {type: "auto"}` and `strict: true` for valid arguments.